At a game studio on Claude Enterprise, a narrative writer named Sofie went on leave and was removed from the organization. She had been working in the new version of Claude projects (beta), and her lead, Raj, now can't open any of those projects. He wonders whether they were erased.

They weren't. In the new version of projects (beta), a project stays with the account of the user who was removed from a Team or Enterprise organization, and other members have no way to open it. If Sofie's account is re-added, her projects come back with it. Raj can't get them from an organization data export in the meantime either, because exports don't yet include the new version of projects (beta).